A backend developer at a food delivery startup has just finished a small bug fix. He would like to hand off the pushing, the opening of a request, and the cleanup afterward, just for his own change.

Developers can try Anthropic's Claude Ship on their own pull requests with a command in Claude Code. After updating Claude Code, he runs this when the change is ready:

```
/ship
```

Claude pushes the change, opens the pull request, reviews it, and works on feedback and failing checks to help get it ready to merge. What can actually merge depends on the developer's permissions and the repository's branch rules.

The `/ship` command began rolling out in Claude Code and the desktop app on November 23, 2026.